**Why is there no Google sign-in page when the app starts?**

*I'm rolling out Claude Desktop on 3P against Google Cloud's Agent Platform. I pushed our OAuth client ID to a test laptop, but the app never asks anyone to log in with Google. What did I miss?*

Probably the client secret. In-app Google sign-in for Claude Desktop on 3P with Google Cloud's Agent Platform (formerly Vertex AI) needs two configuration keys set as a pair: `inferenceVertexOAuthClientId` and `inferenceVertexOAuthClientSecret`. When both are present, the app displays a **Sign in with Google Cloud** page at first launch. With just one of the two set, whichever one it is, that page doesn't appear. Add the missing key to the configuration that you deploy.